**This is my first time trying to figure out my taxes and I honestly don't know what information I'd need. If I use the TurboTax plugin in Claude, do I have to finish everything before I find out whether I owe money?**

No, not according to the Intuit TurboTax listing in the Claude marketplace. It describes "a simple tax estimator that guides you through the info you need" and says you see your refund or amount owed as you go. In other words, the result appears while you are still supplying information. The guidance also speaks to your first worry, since the listing says the estimator leads you through the information required. The listing presents this estimator as the place to start, with expert help available afterward when you are ready for it.